"Grounded in prerequisite" is a line of the teacher plan that Anthropic's `k12-lesson-differentiation` skill produces for math lessons. The skill's math reference requires it to reflect which path of the prerequisite fallback chain was taken: the Knowledge Graph lookup, the Common Core (CCSS) proxy, or the concept-level description. Claude is told never to leave the line blank or generic, on the grounds that "a concept-level description is always achievable even when a standard code is not."